**Q: I ran `claude agents` expecting the dashboard of background sessions, but it printed a number and a list of my subagents, then quit. Am I using the wrong command?**

The command is right. `claude agents` opens agent view, Claude Code's research preview screen for background sessions. When it prints a count followed by your configured subagents and exits, agent view is unavailable in your environment.

Start by installing the latest version of Claude Code:

```bash
claude update
```

Then run `claude agents` again. If agent view still doesn't open after the update, check whether it has been turned off. The `disableAgentView` setting set to `true` disables it, and so does the `CLAUDE_CODE_DISABLE_AGENT_VIEW` environment variable. An administrator can also enforce this through managed settings.